A sign-off in `/claude-api build-eval`, the eval-building command of the `claude-api` skill, is an approval that the user gives in prose. There are two, one for the inputs and one for the grading method, and they are the only places where Claude waits for a written answer instead of a click. Silence does not count as approval. Claude's own judgment that the proposal is fine does not count either.